**How do I compute the resize factor for computer use on a model older than Claude Opus 4.7?**

*We maintain an integration on an earlier model and need the exact limits.*

Models before Claude Opus 4.7 take images up to 1,568 pixels on the long edge and approximately 1.15 megapixels overall. Compute a factor for each limit and use the smaller, capped at 1.0 so that small screens are left alone. In Python:

```python
import math

screen_width, screen_height = 1512, 982

def get_scale_factor(width, height):
    long_edge_scale = 1568 / max(width, height)
    total_pixels_scale = math.sqrt(1_150_000 / (width * height))
    return min(1.0, long_edge_scale, total_pixels_scale)

scale = get_scale_factor(screen_width, screen_height)
scaled_width = int(screen_width * scale)
scaled_height = int(screen_height * scale)
```

Apply the same factor to width and height before sending the screenshot. For 1512x982, the long edge already fits, so the pixel total sets the factor.